Lucia, a product manager, opens a prototype at a localhost address in the built-in browser of the Claude desktop app and asks Claude in Cowork to click through it. Claude can't use its tools on the page, although a developer next to her has Claude working on a local preview in the Code tab.

Their organization's managed settings explain the difference:

```json
{
  "browserExternalPageTools": "disabled"
}
```

With `browserExternalPageTools` disabled, Claude in the desktop app's Cowork and chat can't use its tools on pages in the built-in browser, and that includes localhost pages. The Code tab behaves differently: Claude's tools are off for external pages in the Browser pane, while local dev server previews keep working with them. The key is managed-only and read by the desktop app, and the terminal CLI ignores it.